Boxes of new equipment have arrived at a logistics company, and Mei, who keeps the equipment records, wonders whether her AI assistant has tools for records of hardware, makers, locations and software.

For a team on LogMeIn Resolve, the Resolve connector in the Claude marketplace lists tools in all of those areas. Its asset tools include:

- `create_asset`
- `create_asset_common_model`
- `create_asset_label`
- `create_asset_location`
- `create_asset_location_details`
- `create_asset_manufacturer`
- `get_asset`
- `delete_asset`

For software, the list includes `create_software` and `delete_software`, and for devices it includes `get_device`. Mei works with the connector by asking Claude in plain language. It acts on her behalf as the signed-in user and stays within her existing Resolve permissions. According to the listing, read actions never change data, while creates and updates are hers to approve.